The frontend-design skill lives in the anthropics/claude-code GitHub repository at `plugins/frontend-design/skills/frontend-design/SKILL.md`. It gives a fuller treatment of avoiding generic AI design than the `<frontend_aesthetics>` snippet, which is a short system-prompt directive against overused fonts, cliched colors, and predictable layouts. On Claude Sonnet 5 the snippet still works well when paired with the two variety approaches: specifying a concrete alternative design and having the model propose options before building.